**Our Claude support agent can issue refunds through a tool. I want to rerun last week's tickets at several effort levels. Anything to watch for?**

Yes: rerunning those tickets could issue the refunds again. An effort sweep on the Claude API replays the same sample requests at each `output_config.effort` setting, and a replay that executes a tool changing real state changes it for real. Before you start, point the replay at a scratch environment or replace the refund tool with a stub. If you can do neither, sweep only the tickets that are safe to replay, and state in your results that the others were left out. A measurement of effort is never worth a production mutation.